**Unfamiliar event: `agent.thread_context_compacted`**

*Got this three times in a single Managed Agents session. Error? Duplicate delivery?*

Neither. That event is how Claude Managed Agents reports that it compacted the session's conversation history, meaning older content was summarized so the history fits the context window. Each compaction emits one event, so three events correspond to three compactions over the life of that session.

You didn't need to enable anything for this to happen. Compaction in Managed Agents is always on and is in beta, unlike the Messages API, where it runs only after you opt in with a `compact_20260112` edit. If you want to record when a session's history was condensed, `agent.thread_context_compacted` is the event to log.